As a command, `ant beta:worker run` has a narrow job in self-hosted Claude Managed Agents (beta): it handles one session that was already claimed, then exits. That makes it the entrypoint to use for a per-session sandbox. Claiming work items from the environment's queue belongs to the other `ant` CLI worker command, `ant beta:worker poll`.

```bash
# entrypoint of a per-session sandbox
ant beta:worker run
```